`RunCustomTool` and `Approve` are names for two functions that the developer writes when handling Claude Managed Agents (beta) events in C#. The first executes a custom tool and returns its text output. The second decides whether a paused call may proceed, by asking a person or applying your rule, and denies when the run is unattended. Each takes the same two arguments: the tool's name, and its input as an `IReadOnlyDictionary<string, JsonElement>`.

```csharp
bool allowed = Approve(call.Name, call.Input);
string text = RunCustomTool(call.Name, call.Input);
```